A network administrator at a university notices that laptops and servers report detailed activity to the security team, while the VPN appliance and campus routers send almost nothing. He wonders whether that gap matters.

According to Mandiant, it does. Mandiant reports that attackers deliberately target edge and core network devices such as VPNs and routers, which typically lack endpoint detection and response (EDR) telemetry.

Anthropic Cybersecurity Lead Michael Moore cites this finding in "Seven security projects for defenders to start now" (December 2026) and recommends bringing logs from those devices into the same logging pipeline as the rest. He adds four more sources to include: hypervisors, SaaS applications, build systems, and the organization's own AI agents. The administrator's task is to route the VPN and router logs into the central pipeline and then check that each of those four sources feeds it too.